After choosing a tool and filling in its inputs in the MCP Inspector, the Python MCP SDK's browser tool for debugging MCP (Model Context Protocol) servers, one click runs it. The label on that button depends on the Inspector version. Instructions written for version 1 say "Run Tool". In version 2, now launched by `mcp dev`, look for "Execute Tool".